The **Claude's access** table on a Claude Tag channel's page includes rows for bundles attached by channel rules, next to bundles that were added straight to that Slack channel. A channel rule matches channels by name pattern, and a channel holds no rules of its own, so changing what a rule attaches means editing the rule. The rows can come from two scopes at once, since rules for all workspaces and rules on the channel's workspace both contribute their bundles.